Deciding that the sampling loop in Anthropic's computer use demo has gone idle takes three conditions: no status widget on the page, two or more chat messages, and still no widget after a four-second pause. If they are never met, the polling stops at its deadline instead. The check works because Streamlit shows that widget for as long as the script, and therefore the loop, is running. `drive.py`, the Playwright script in the claude-quickstarts `verify` skill, finds it with this locator:

```python
page.locator("[data-testid='stStatusWidget']").count()
```